Every week, Lin, the volunteer maintainer of an open-source mapping tool, rereads the same codebase looking for problems. She wants that chore to run unattended, without a full review from scratch each time.

"Build a Scheduled Repository Reviewer", a standalone recipe of the Claude Agent SDK cookbook in anthropics/claude-cookbooks, builds a read-only agent that reviews a repository on a schedule. The agent resumes its session between runs, so one full baseline review is followed by short follow-ups. It proves that continuity in schema-validated fields that echo the previous review's id and findings.

The notebook, `scheduled_repository_reviewer/scheduled_repository_reviewer.ipynb`, runs the first two cycles by hand. It ends by putting the reviewer on a schedule with its companion script, `scheduled_review.py`, which lives in the same directory under `claude_agent_sdk`.